**Pre-Send Checklist for Process Letters**

This checklist draws on the process-letter skill in the Investment Banking plugin of Anthropic's anthropics/financial-services repository, which drafts letters to buyers in sell-side M&A processes.

- **Check the files.** The skill's output is a Word document (.docx) in professional letter formatting, with a placeholder where the firm letterhead goes, and a track changes version for client review.
- **Check the header.** On an initial process letter or instructions for an indication of interest (IOI), the header should show the date, the deal code name and the word "Confidential", and the addressee is the prospective buyer.
- **Check the tone.** The skill holds that process letters set the tone for the entire deal. The text should therefore be clear, professional and organized.
- **Check for evaluation criteria.** Claude is told to always include them, because buyers want to know how they will be judged.
- **Involve legal.** Any representations or commitments in the letter call for coordination with legal.
- **Get client approval.** The client should review and approve the letter before it is sent, since the client may want to adjust the tone or the terms.
- **Record the distribution.** The skill advises logging who received each letter and when. That log becomes the process tracker.